**The data availability check in Claude financial analysis**

A data availability check is the opening step of a financial analysis session with Claude: the user asks which data sources Claude can reach before requesting any analysis. Typical questions name an integration directly, such as "What S&P Global financial data can you access through Kensho?" or "Can you retrieve segment data through Daloopa?" The answers stop the user from requesting work that depends on unavailable data, and they reveal which integration to specify for each type of analysis.